**Q: If message threads mean I only send one new message per call, my Claude API bill should drop a lot, shouldn't it?**

It shouldn't, because threads save upload time and leave the token count alone. A message thread (beta, flag `message-threads-2026-08-12`) keeps the conversation on the server, so your request gets much smaller, but Claude still reads the full conversation on every call. In the Claude Cookbook's latency optimization test, published November 2, 2026 and run on Haiku 5.5 with prompt caching on, the cost was the same with and without threads. What improved was time to first token, the wait before any response appears. To avoid reprocessing the same prefix, use prompt caching by keeping `cache_control` on every request, since threads don't cache the prompt.